The Google Drive listing in the Claude marketplace makes a specific claim about finding files. According to the listing, Claude connected to Google Drive can locate a particular document even when the user cannot recall exactly what it is called. In the listing's words, Claude "can find specific documents even when you don't remember the exact name."